An organization's default design system in standalone Claude Design (claude.ai/design) can keep that status after moving to Claude. If it moves and is shared with everyone in the organization, it also becomes the default design system in Claude. The exception is an organization that has already set a default in Claude, where this doesn't apply.